**Do I need to keep worker logs if I already store every session event?**

*We archive all events from our Claude Managed Agents sessions, so I was going to discard stdout from the self-hosted workers. They have memory stores attached.*

Keep the worker logs. When the worker can't mount a memory store, or when its background sync between the sandbox and the store fails, it writes the failure to its log and reports nothing to the session. Your event archive will contain no error event for either kind of failure.

Lines such as `the work item carried no sessions token` or `something already exists at the memory store's path` are what name the cause. After a mount failure, the only sign on the session side is that it sits `idle` with the stop reason `requires_action`.